A member of a Claude Team or Enterprise organization may find no directory plugins when browsing, even though those plans support them just as Free, Pro, Max, and Ultra do. On Team and Enterprise, the directory shows up only when the organization keeps it, which is an Owner's choice. The directory is one of three origins for what the plugins page at claude.ai/customize/plugins lists; the other two are Anthropic's default marketplaces and plugins provided by the organization.